A freelance consultant writes onboarding notes for clients whose marketing teams use Claude. One client has added a connection for email delivery and competitor data, and the consultant wants an exact inventory of the actions it exposes so that staff recognize the names when they see them.

The connection is the Validity Engage plugin from the Claude marketplace, and it provides five tools, the named functions that a plugin makes available to Claude:

- `ask_ValidityEngage`
- `engage_suggestions`
- `get_user_profile`
- `get_weekly_trends`
- `show_email_preview`

Spelling matters when copying these into notes: only `ask_ValidityEngage` contains capital letters, and the other four are lowercase words joined by underscores. Alongside the list, the consultant can record that the plugin is read-only, does not currently support Pre-send QA, and requires an authenticated Validity account, with users signing in through their Litmus login.